A pull-request bot should be told to lint its changes at the moment it is wrapping up, not on every later turn. The developer's workaround inserts a note for one request and strips it out for the next, which risks a 400 error on models with preserved thinking such as Claude Opus 5.5, because removing sent text invalidates the thinking after it.

The Claude API has a beta feature for this, the turn-scoped system message. Set `clear_at` on a system message, and send the beta header `mid-conversation-system-clear-at-2026-08-21`:

```json
{
  "role": "system",
  "clear_at": "next_user_message",
  "content": "Run the linter before you report that a task is done."
}
```

Place it after the user message that carries the `tool_result` blocks. The API clears it at the next user message, so the bot's code leaves it in `messages`. On Claude Sonnet 5.5, don't send one after every tool result.